**Fetching, editing and posting Jira comments**

When the IDs of several Jira Cloud comments are already known, they can be fetched together by sending `{"ids":[...]}` to `POST /rest/api/3/comment/list`. Reading, editing or deleting just one uses `GET`, `PUT` or `DELETE` on `/rest/api/3/issue/{keyOrId}/comment/{id}`. Posting a new comment, as shown in the jira plugin of Anthropic's claude-tag-plugins repository, takes `{"body":<ADF>, "visibility":{"type":"role","value":"Developers"}}`, where ADF is Atlassian Document Format. Browsing a thread yields paged results under `.comments`, sortable with `orderBy` set to `created` or `-created` and expandable with `expand=renderedBody`. Posting and browsing share one path, `/rest/api/3/issue/{keyOrId}/comment`.